**Worked Example: A Request Moving Through Asana**

This hypothetical example follows one request through Asana, the agentic work management platform on the Claude Marketplace. The team and request are illustrative, and the capabilities are those that Asana's listing describes.

Suppose a marketing team regularly receives requests for campaign work.

1. **Build the automation.** A team member opens AI Studio, Asana's tool for building AI automations. It supports intake, routing, approvals, and status updates, and it requires no code. The team member builds an intake automation to receive requests and a routing automation to direct them.

2. **An agent does the work.** A request arrives and an AI agent works on it. Under Asana's built-in governance, this agent, like every agent, has an identity, scoped permissions, spend limits, and an audit trail.

3. **A decision goes to its owner.** Partway through, a choice between two campaign directions calls for judgment. In what Asana calls human-agent handoffs, the agent sends such a decision to the person who owns it.

4. **The agent resumes.** That person finishes the step, and an agent picks up the next one.

The example uses three distinct parts of Asana. AI Studio is where the automations are built, handoffs move work between agents and people, and governance applies to each agent. The listing says the governance controls exist so that IT, Legal, and Finance can say yes.